An overnight job with no one watching still needs a policy for tool calls that pause for confirmation. In Claude Managed Agents (beta), the basic workflow-following loop leaves those calls unanswered, and they wait with no time limit. Approving them all would unblock the work but reduce `always_ask` to always allow, so the unattended answer is to deny. The branch that gives this answer matches `agent.tool_use`, `agent.mcp_tool_use` and `agent.custom_tool_use` events whose `evaluated_permission` is `ask`.